**From `medium` to `high` on Opus 4.6 and Sonnet 4.6**

`high` replaced `medium` as the starting effort level for two models, Opus 4.6 and Sonnet 4.6, when used by subscribers on the Pro or Max plan. The change was to the default setting in Anthropic's terminal coding tool. It shipped in Claude Code version 2.1.117.